Marcus administers Claude for an Enterprise organization that has started running coding tasks on five of its own machines. A developer asks him to send her work to "the third box," and he searches the admin screens for a way to pick or restart that machine.

Claude Code self-hosted environments (public beta on Team and Enterprise plans, off by default) split these responsibilities. An environment is a named group of runners, and Marcus manages it on the **Cloud environments** page in claude.ai admin settings. Runners are the processes that execute sessions, and his team starts and manages them on its own infrastructure.

Sessions are routed to an environment, not to an individual runner. The developer selects the environment in the picker when starting a session, and a runner from that group claims the work from the environment's queue.